**From text replies to real actions in an SDK agent**

A developer who wants Claude to open a file, execute a command, look through a codebase or reach an outside service needs more than a text reply, and text is all Claude can produce on its own. In the Claude Agent SDK, for both Python and TypeScript, those abilities come from tools. The built-in set included with the SDK is the one that Claude Code itself runs on.